**`Ctrl+O`, fullscreen clicks and `--verbose` for cross-session messages**

`Ctrl+O` opens Claude Code's transcript viewer, where the full text of a message from another session appears under the sender's session name. In fullscreen rendering, clicking a preview line that omits part of the message expands it in place. A session started with `--verbose` shows the full text instead of the one-line preview. When Claude is busy and hasn't received the message yet, the end of the transcript lists it under `Waiting to be delivered`, which requires Claude Code v2.1.309 or later.